**`BetaMemoryToolHandler` in Java, and its siblings**

`BetaMemoryToolHandler` is what a Java developer implements to connect the Claude API memory tool, Claude's persistent file store, to application storage. Three other SDKs offer the same help in a different form. TypeScript has `betaMemoryTool`, while Python and C# both provide `BetaAbstractMemoryTool` to subclass. In all four languages the helper takes care of the tool interface and the tool-use loop. You bring the backing store, whether disk files, a database, cloud storage or encrypted files. The helpers are in the beta namespace, although the tool requires no beta header.